# Decision guide: build an MCP client, an MCP server, or both?

The Model Context Protocol (MCP) has two sides. The chatbot project in the Claude Academy course "Claude with Google Cloud's Vertex AI" shows what each side does. Its MCP client takes care of user interactions and talks to Claude. Its MCP server offers tools, in that case for reading and updating documents. Those two pieces are the main components of the chatbot.

A real-world project typically implements one of the two sides and not both. The goal of the project points to the side that is needed.

| Your goal | What you might build | What you can skip |
|---|---|---|
| Expose your service's capabilities to AI models | Only an MCP server | An MCP client |
| Connect to existing MCP servers that other developers built | Only an MCP client | An MCP server |
| Study how the two sides communicate and work together | Both, as the course chatbot does | Neither |

**You own a service and want AI models to use it.** An MCP server alone can meet that need, because exposing capabilities is the server's role.

**You want to use what others have already published.** When the MCP servers you need already exist, an MCP client alone is enough to connect to them.

**You are learning the protocol.** The course chatbot includes a client and a server purely for educational purposes. Its two-sided layout is a teaching choice, and it differs from the typical real-world project, which picks one side.